Municipal zoning codes can run to enormous single pages, and an architecture firm's permit assistant keeps pulling them in whole. The developer has tried adding "read only the beginning" to the prompt. The assistant runs on a self-hosted Claude Managed Agents server and reads pages with the `web_fetch` tool.

A server setting handles this directly. `web_tools.max_content_tokens` limits how many tokens of each fetched page the model reads. The developer adds the setting with the desired token count and applies the change.

The limit counts per fetched page, and it covers every agent on the server, so other agents at the firm that read long documents are capped as well. Adding it also turns on web tools if they were off, which makes both `web_search` and `web_fetch` available through the inference provider. Each fetch still adds a model request that the provider bills.